**I figured transcripts vanish once an agent finishes its task, like a normal request and response. True for Claude Managed Agents sessions on my own sandbox?**

No, they stay. A session in Claude Managed Agents is a stateful resource rather than a one-off exchange, so its transcript persists until you delete it. Finishing the task does not count as deleting.

This holds for sessions in self-hosted sandboxes, the beta setup where a worker process on your infrastructure executes the tool calls. Claude still runs on Anthropic's side there, and tool inputs and outputs still travel to Managed Agents so that the model can decide its next step. If you want a transcript gone, deletion is an action you have to take yourself.